**Streaming: at what point can I log the advice, and when do I get its token counts?**

They arrive in different events. When a call to the advisor tool (beta header `advisor-tool-2026-03-01`) completes, the `advisor_tool_result` block comes fully formed in one `content_block_start` event. No deltas follow for it, so you can record the block right away with nothing to accumulate. The executor model's output then resumes streaming.

The token counts come afterward in a `message_delta` event, whose updated `usage.iterations` array reflects the advisor's usage. Look for the entry with `type: "advisor_message"`, which is billed at the advisor model's rates. Top-level `usage` fields won't include it, as they cover executor tokens only.